An engineer at a game studio has split his screening service into two layers. The front proxy logs HTTP headers, while the scanner behind it sees only the JSON body. He has started matching the two logs by timestamp, which goes wrong whenever several requests arrive together.

His service is an AI security server for Inference hooks, the Claude Enterprise-only feature in which Anthropic posts each governed request to an organization's endpoint and waits for an allow or deny verdict. The protocol already supplies the link he needs: the `webhook-id` header equals the `request_id` field in the request body. The proxy can log the header, the scanner can log the body field, and the two lines match on one value.

```python
# Python: headers and raw_body come from the incoming request
import json

frame = json.loads(raw_body)
same = headers["webhook-id"] == frame["request_id"]  # True
```